**My dev box is headless and I only reach it over SSH. Our Claude Code setup uses SSO through a Claude apps gateway, so I assume I can't sign in without a browser on that machine?**

You can. Sign-in to the Claude apps gateway uses a device flow, which separates the CLI that polls for approval from the browser that grants it, so the two can be on different computers. Connect to the remote machine over SSH, run `/login` in Claude Code there, and open the verification link in the browser on your laptop. The remote box needs no display.